**Auto-connect** (`oauth.autoConnect`), which signs Windows users in to a managed MCP server without a click in Claude Desktop 20.10192.0 or later, isn't limited to Microsoft Entra ID and AD FS. Another identity provider that accepts the Windows sign-in can be used once its address is in the Local intranet zone. If that provider sends the sign-in on to another host, add the host to the entry's **Additional redirect referrer hosts** field.